Rocket handles both short and complex website prompts, according to Anthropic's case study. A single sentence asking for an indie electronic artist's landing page returns a complete site with animations, embedded audio tracks and a visual language that matches the genre, and very few follow-up prompts are needed. For more complex requests, Rocket generates multi-page websites with booking flows, forms and navigation. It chooses fonts, color schemes and layout from the context it infers from the prompt.